Before trying the tool, a skeptical senior partner asks a plain question: while working on one client's case, will it look at another client's files?

The litigation-legal plugin in Anthropic's claude-for-legal repository keeps each matter in its own folder under `matters/`. Its practice-level CLAUDE.md, the practice profile, carries a flag named `Cross-matter context:`, and that flag is `off` by default. The plugin's `matter-workspace` skill states the rule for that setting: a skill working in matter A "**never reads** files in `matters/B/` for any other `B`. Period."

The skill describes this as "the confidentiality guarantee the setting exists to provide." The partner can check the current value by opening the practice-level CLAUDE.md and reading the `Cross-matter context:` line.